A multiplayer agent, as described in the Claude Academy course Building Effective Human-Agent Teams, is an AI agent with three key capabilities. The first is its own identity and credentials, so it operates as itself. The second is shared memory, which grows from every person who works with the agent. The third is shared context, meaning the information the team shares with the agent to keep it current.